A language tutoring app uses Claude with a dictionary tool, driven from Go with `RunToCompletion()`. The developer wants to check every intermediate message against the lesson's vocabulary list and adjust the following request when something is off, yet that method hands back the final message.

The beta tool runner in the Claude API's Go SDK, which manages the tool use loop, can be stepped for this purpose. `NextMessage()` iterates step by step, and the `All()` iterator processes each message in the conversation. Either one lets the app read a message to inspect or validate it. To change what is sent afterwards, the runner has a public `Params` field that lets you adjust the next request. The tutoring app gets its checks without moving to a hand-written loop.